**Q: My understanding is that an MCP server is just a list of tools Claude can call. Am I missing anything?**

Tools are one of three forms. A Model Context Protocol (MCP) server exposes its capabilities to Claude as tools, resources and prompts:

- **Tools** are actions that Claude can perform, such as search, create and modify.
- **Resources** are data that Claude can access, such as files, documents and records.
- **Prompts** are predefined interactions for specific tasks.

This holds whether the server is local, running on the user's device, or remote, hosted on the internet. When you design a server for Claude, sort each capability by asking whether it is something to do, something to read, or a ready-made interaction.